**Design note: what remains after a user leaves an app built on Claude Managed Agents**

Our app gives each user a vault, the Claude Managed Agents resource that holds a user's third-party credentials, and starts sessions that reference it. Vaults are a beta feature served through the Managed Agents API on the Claude API, Claude Platform on AWS, and Claude Models on Google Cloud (Anthropic managed). This note records what offboarding does to each kind of data.

**Credentials.** One request, `POST /v1/vaults/{id}/archive`, handles them all. The archive cascades from the vault to each credential, purging secrets while retaining the records for audit.

**Sessions.** Archiving the vault blocks future use: a session created later with that vault fails. It does not stop a session that is running, which continues.

**Transcripts.** Sessions hold state, and their transcripts are kept until we delete them. If offboarding should remove them, it needs its own deletion step.

**Platform terms to keep on record.**

| Term | Status |
| --- | --- |
| Zero data retention (ZDR) | Not eligible, apart from self-hosted Managed Agents under Legacy ZDR |
| HIPAA | Not eligible, for vaults and every other Managed Agents sub-feature |

The endpoints these terms cover are `/v1/agents`, `/v1/sessions` and `/v1/environments`.

**Resulting order.** Stop creating sessions for the user, archive the vault, then delete the transcripts we do not intend to keep.